**Q: Can Claude narrow Medidata's site predictions by anything finer than phase and indication? Our protocol has tight eligibility rules and several arms.**

It can. With the Site Ranking service of the Medidata connector, you can ask Claude for the top n predicted high-performing sites using core criteria (phase and indication) or more granular ones, including age, eligibility, and number of study arms. You can also ask for a percentage cut instead of a fixed count, for example:

"Which sites rank in the top 25% for predicted performance based on my specified criteria?"

Site Ranking orders sites by predicted enrollment rate. It is limited to subscribed customers of Medidata's Intelligent Trials/Study Feasibility application, and your subscription access must match the queries.